**Q: I'm new to building skills. When Claude is testing my skill with skill-creator, does it do anything while the test runs are still going?**

Yes. The skill-creator skill, in Anthropic's claude-plugins-official GitHub repository, tells Claude not to simply wait for the runs to finish. The runs are subagents executing each test prompt, one with the skill and one as a baseline. While they work, Claude drafts quantitative assertions for each test case, meaning checks that will later be evaluated against the outputs, and explains them to you. If assertions already exist in `evals/evals.json`, the file where skill-creator saves test cases, Claude reviews the existing ones and explains what each of them checks.